**Where the server behind Claude's Litmus Edge access runs**

To reach Litmus Edge industrial devices from Claude Desktop, a user needs a server running on their own network, called the Litmus MCP Server. The GitHub address given for it on the Claude marketplace is https://github.com/litmusautomation/litmus-mcp-server, under the `litmusautomation` account. Claude Desktop is then linked to this self-run server by an extension that bridges the two, and that extension is Litmus MCP.